An astronomy app explains whatever object a user points the phone at. Claude's explanations overflow the small card on screen, so the developer added "maximum 60 words" to the prompt and wrote a script that counts words and retries when the reply runs over. Every retry adds to the wait.

Two prompt changes suit the Claude API better. The first is to ask directly: tell Claude to be concise, or to reduce its verbosity when the output is longer than wanted.

The second is to change the unit of the limit. Large language models count tokens instead of words, so an exact word count or a word count limit is a less effective request than a limit in sentences or paragraphs. The prompt could say, "Be concise. Describe this object in 3 sentences." Shorter output also helps speed, because the fewer tokens the model generates, the faster it responds.